**Comparing the `token_endpoint_auth` options of a vault credential**

An `anthropic_beta_vault_credential` in the Anthropic Terraform provider can hold an OAuth credential for an MCP server together with settings for refreshing its access token. Those settings include `token_endpoint`, the URL used for the refresh, and `auth.mcp_oauth.refresh.token_endpoint_auth`, which offers three optional nested blocks.

| Block | How the client secret is sent | What replaces the resource |
|---|---|---|
| `client_secret_basic` | To `token_endpoint` with HTTP Basic authentication | Configuring or removing the block |
| `client_secret_post` | To `token_endpoint` in the POST body | Configuring or removing the block |
| `none` | No secret argument is listed for it | Changing it |

Replacement means that Terraform destroys the credential and creates it again. Moving from `client_secret_basic` to `client_secret_post` removes one block and configures the other, so that move cannot happen in place.

The two secret-bearing blocks differ in how the secret travels, and they share their arguments. Each takes the OAuth client secret in `client_secret_wo`, a sensitive, write-only string that Terraform never stores, and each pairs it with `client_secret_wo_version`.

```terraform
token_endpoint_auth = {
  client_secret_basic = {
    client_secret_wo         = "<client secret>"
    client_secret_wo_version = 1
  }
}
```

A new secret within the same block does not need a replacement. Terraform cannot tell that `client_secret_wo` has changed, so you change `client_secret_wo_version` as well, and the configured secret is sent to the API in place. The version can be any number and is not itself sent to the API. Two other companions under `auth.mcp_oauth` behave identically: `access_token_wo_version` for the access token and `refresh_token_wo_version` for the refresh token.